**The unmanaged agent-loop run in the Claude Cookbook cost optimization notebook**

The Claude Cookbook notebook "Cost Optimization on the Claude API", published August 9, 2026, ran an unmanaged agent, meaning one with no context pruning, over three insurance claims in a single conversation with prompt caching on. A tool returned a 5,000-row claims ledger, which raised the context from 13,239 tokens on turn 1 to 148,483 tokens on turn 2. Context then held between about 149K and 154.5K tokens through turn 11. The run cost $1.7945 in total.